Two colleagues hit the same unexplained Claude Code error and both want Anthropic to see it. Bea is signed in with Anthropic credentials. Rahim uses Claude Code through Microsoft Foundry.

Both run `/feedback` inside Claude Code, with different results. For Bea, the command sends the conversation transcript and her description to Anthropic, which requires authentication. The command also offers to open a prefilled GitHub issue.

For Rahim, `/feedback` saves a local archive instead of sending to Anthropic. He can pass that archive to his Anthropic account representative. The same local-archive behavior applies on Amazon Bedrock, Google Cloud's Agent Platform, and other third-party providers, and whenever no Anthropic credentials are configured. An organization's policy can also disable `/feedback`, in which case the command answers that it's disabled.